**Can the appendix of an `earnings-preview-single` report just cite "S&P Capital IQ" for a revenue figure?**

No, S&P Global's `earnings-preview-single` skill forbids writing "S&P Capital IQ" with no detail. For raw financial data such as revenue, EPS, prices or market cap, the Source & Derivation column of the appendix must name the MCP function, meaning the tool call that fetched the data, along with its key parameters. The required format is:

```
S&P Capital IQ — [function_name](identifier='[TICKER]', line_item='[item]', period_type='[type]', period='[Q# FY####]')
```

The stated reason is that the reader must know exactly which data point from which tool call produced the number.